**The rubric in the hiring-screener skill**

Anthropic's Small Business plugin, published in the GitHub repository anthropics/knowledge-work-plugins, includes a skill called hiring-screener that screens job candidates for a business owner. Its central object is the rubric, defined as the list of things the job actually requires. Everything downstream is measured against the rubric and against nothing else.

A rubric can come from three places, and the skill ranks them. The preferred origin is another skill, `job-post-builder`, which produces the job post, the structured interview guide and the scoring rubric together. If that skill has run, the rubric already exists and is already agreed. The second choice is to derive the rubric from the job post: Claude reads the post, pulls out every stated requirement, responsibility and preference, and shows the result back for correction. The last choice is to build the rubric with the owner on the spot through fifteen minutes of questions, a route reserved for cases where there is no post.

Whichever origin applies, the order of work is fixed. The skill's rubric reference, `reference/rubric.md`, says: "Do not read resumes before the rubric exists." Its reasoning is that once the candidates have been seen, the rubric gets written to fit whoever looked good. It calls that exactly backwards and impossible to defend later.

The finished rubric sorts its items into three tiers, and the skill holds that the tier matters more than the wording. A must-have item disqualifies a candidate who lacks it. Should-have items are the real differentiators; they are weighted and scored, and the ranking comes from them. A nice-to-have item carries a small positive weight and never disqualifies anyone.